**A whole catalog, or one entry**

A developer for a town library is building a Claude-based assistant. Her app needs two kinds of lookup: the full list of reading guides, which always lives in the same place, and any single guide chosen by its ID. Neither lookup should change anything.

Resources in the Model Context Protocol (MCP) fit both cases. MCP connects Claude to external services and data sources, and resources are the app-controlled primitive that exposes read-only data. They come in two kinds. Direct resources have static URIs, which are fixed addresses. Templated resources take parameters.

She defines the list of guides as a direct resource with a static URI and the single-guide lookup as a templated resource with the ID as its parameter. Both go in her MCP server, built with the MCP Python SDK, and her MCP client reads them.